**A redirect port that changes every session**

If an authorization server for a Claude connector sees a redirect URI such as `http://localhost:3118/callback`, it shouldn't treat `3118` as a value to pin. The port is temporary, and the next session can use another, so any port must be allowed. This pattern is the RFC 8252 loopback redirect, and it comes from Claude Code, which authenticates to remote MCP servers as a native client instead of using the fixed callback URL of the hosted Claude apps.